An engineering manager at a game studio has a contract that lists distinct per-token prices for a particular model, not a single percentage off. He wants the studio's Claude apps gateway to count spend at exactly those numbers.

The optional `overrides` field under `pricing` in `gateway.yaml` is built for this. It holds rows shaped as `{upstream, model, input, output, cache_read, cache_write_5m, cache_write_1h}`, where an upstream is a configured destination for inference, such as Amazon Bedrock. The five rates are written in USD per million tokens.

Every rate must be greater than 0 and at most 10000, so a zero rate is not allowed. The two separate cache write keys require Claude Code v2.1.334 or later; on earlier versions, a single `cache_write` key takes their place.